# How to parse a `.local.md` plugin settings file in bash

A Claude Code plugin that follows the pattern in the plugin-settings skill (from the plugin-dev toolkit) keeps its settings in one file per project. The file has two parts: YAML frontmatter, which holds structured fields between two `---` markers, and a markdown body for prompts or additional context. The skill supplies a bash snippet for each part. In all of them, `$FILE` is the path to the settings file.

**1. Locate the file.** It sits in the `.claude/` directory under the project root and carries the plugin's name:

```
project-root/
└── .claude/
    └── plugin-name.local.md
```

**2. Extract the frontmatter.** This `sed` command prints the lines between the `---` markers and drops the markers themselves:

```bash
FRONTMATTER=$(sed -n '/^---$/,/^---$/{ /^---$/d; p; }' "$FILE")
```

**3. Read one field.** Replace `field` with the key you need:

```bash
VALUE=$(echo "$FRONTMATTER" | grep '^field:' | sed 's/field: *//' | sed 's/^"\(.*\)"$/\1/')
```

The pipeline works in three stages. `grep` finds the line that begins with the key, the first `sed` strips the key and the spaces after it, and the second `sed` removes double quotes that surround the value.

**4. Extract the body.** The markdown content that follows the second `---` comes from `awk`:

```bash
BODY=$(awk '/^---$/{i++; next} i>=2' "$FILE")
```

The counter `i` goes up at each marker line, and lines print only once two markers have been seen. Step 3 depends on the `FRONTMATTER` variable from step 2, while step 4 reads the file directly.